Portfolio rebalance review is a skill that Anthropic includes in the Claude for Financial Advisors plugin. It measures a client's portfolio against the target allocation and flags both drift and concentrated positions. It then creates a first draft explanation, which an advisor would otherwise write from scratch. Client communications and investment recommendations remain subject to human review and approval.